Last month Amara added her game's repository to a Claude project and selected only the folder with the physics code. Teammates have merged plenty of work since then, and her attention has moved to the audio system. Her plan is to build a new project from scratch.

She doesn't have to, because a Claude project that uses the GitHub integration has two icons for these jobs. The "Sync" icon makes sure she is working with the most up-to-date version of the codebase, which covers the changes her teammates made. The "Configure files" icon modifies which files and folders Claude analyzes, so she can add the audio folder and drop the physics folder. The two solve different problems: "Sync" deals with how current the content is, and "Configure files" deals with what is selected.